After being added to a batch of new project groups, a shift supervisor at a shipyard loses access to the weld-log agents, though nobody touched the server's settings. The yard uses Microsoft Entra ID for single sign-on to a self-hosted Claude Managed Agents server.

Entra ID leaves the `groups` claim out of a token when the person belongs to many groups. Without that claim, the supervisor matches no entry in `roles`, the list that maps groups to server roles.

Either of two changes prevents it. The identity team can have Entra ID emit only the groups assigned to the application. Or it can assign app roles to people in Entra ID and add this line to the issuer entry, so that the server reads app roles in place of groups:

```yaml
groups_claim: roles
```